An inventory tool for Claude Managed Agents (beta) might need to show which agents exist, which versions each one has, and which sessions have been created. Three `GET` requests supply those answers. Agents come from `/v1/agents`, the ListAgents operation. The versions of a particular agent come from `/v1/agents/{agent_id}/versions`, which is ListAgentVersions and needs that agent's ID in the path. Sessions come from `/v1/sessions`, or ListSessions; this endpoint is paginated, so the tool reads it page by page.